**I'm modeling my own deploy command on the conditional one in plugin-dev's command-development skill. What rules does it apply for branches, tests and environments?**

The example conditional deploy slash command in the `advanced-workflows.md` reference (Anthropic's `claude-plugins-official` repository) checks three conditions. For the git branch, main or master requires approval, a feature branch gets a warning about the target, and a hotfix goes through a fast-track process. For tests, a failure stops the workflow so the tests can be fixed first, while a pass lets it continue. For the environment, passed as the first argument `$1`, the command reads:

```markdown
3. Environment:
   - If $1 = 'production': Extra validation
   - If $1 = 'staging': Standard process
   - If $1 = 'dev': Minimal checks
```